**I opened one of my matter folders from Anthropic's litigation-legal plugin and found a few Markdown files. What is each one for?**

Each `matters/<slug>/` folder follows a fixed layout set by the `matter-workspace` skill in anthropics/claude-for-legal. `matter.md` describes the matter itself: client, counterparty, matter type, key facts and overrides. `history.md` is a dated log covering events, decisions, drafts and reviews. `notes.md` is for free-form working notes. There may also be an `outputs/` subfolder, which holds skill outputs produced for that matter; it is optional, so its absence is normal.